**When a batched Claude request fails with an error**

Suppose one request in a Message Batch is invalid, or it meets an internal server error during processing. No message is produced for it, and you pay nothing for that request. To learn what went wrong, read `result.error`, which follows the API's standard error shape. The Claude Message Batches API reports this outcome with the result type `errored`.